# Skill scanning in Claude Desktop on third-party (3P)

Users of Claude Desktop on 3P can create or upload their own skills, and they can upload plugins, which bundle items such as skills, hooks, slash commands, sub-agents, and MCP servers. Skill scanning is the feature that inspects this user-supplied content for signs that it is malicious. Hidden code execution, credential exposure, and data exfiltration are examples of what it looks for. Scanning covers skills that users create or upload in the app, and from Claude Desktop 20.10192.0 it covers uploaded plugins too. Nothing is scanned until an administrator turns the feature on.

## What starts a scan

Four actions in the app start a scan: creating a skill or plugin, uploading one, editing one, and having Claude save one. The new version is unavailable while the scan runs, and a version that fails is blocked.

Meanwhile, the version that the user had before remains in use until the new one passes. Versions of Claude Desktop before 20.12914.0 give this continuity to plugins only. On those versions, an earlier skill stops being used the moment its replacement is saved.

## What a scan returns

| Result | Can the saved version be used? |
| - | - |
| **Pass** | Yes |
| **Caution** | Yes |
| **Blocked** | No |
| **Not reviewed** | No |

## An effect on memory notes

The configuration key for the feature, `skillScanningEnabled`, also affects memory. In Claude Desktop 20.12914.0 or later, while the key is `true`, Claude doesn't save a memory note that a model couldn't check.